An engineer building a literature-survey assistant for chemists runs it on `claude-fable-5-1`. He copied a setup from another project in which `claude-opus-5-5` helps plan the work, and now the Claude API answers with `400 invalid_request_error`.

The copied setup is the advisor tool (beta `advisor-tool-2026-03-01`). It pairs an executor, meaning the request's top-level `model`, with an advisor named in the tool definition, and the advisor must be at least as capable as the executor. When the executor is `claude-fable-5-1` or `claude-mythos-5-1`, exactly four advisors are valid: `claude-mythos-5-2`, `claude-fable-5-2`, `claude-mythos-5-1`, or `claude-fable-5-1`. No Opus, Sonnet or Haiku model is on that list.

In Python, the corrected request is:

```python
response = client.beta.messages.create(
    model="claude-fable-5-1",
    max_tokens=4096,
    betas=["advisor-tool-2026-03-01"],
    tools=[{"type": "advisor_20260301", "name": "advisor", "model": "claude-fable-5-2"}],
    messages=[{"role": "user", "content": "Survey recent work on solid electrolytes."}],
)
```